Two skills in Anthropic's ai-governance-legal plugin (claude-for-legal repository) need to know which regulations a company treats as relevant. The gap analysis run by `/reg-gap-analysis` compares new regulations with the scope the user has stated, while `/policy-monitor` watches a regime only if the user marked it in scope. Both get that scope from a 2-3 minute stretch of the plugin's setup conversation in which the user says which regulations are really on their radar. That stretch is Part 2, "Regulatory footprint," of the cold-start-interview skill.